How long should a plain-language check be allowed to run? Tomasz, a data engineer, hit this question while rewriting his Claude Code plugin's shell-script validation so that an LLM judges each Bash command instead.

The plugin-dev toolkit's hook migration guide, in anthropics/claude-plugins-official, says an appropriate timeout for a prompt-based hook is usually 15-30 seconds. A prompt-based hook has `"type": "prompt"` and states its criteria in natural language. Setting the timeout is one step of the guide's migration checklist.

Tomasz can follow the guide's hybrid example, which gives a prompt hook 15 seconds while the quick script-running command hook beside it gets 5:

```json
{
  "type": "prompt",
  "prompt": "Deep analysis of bash command: $TOOL_INPUT",
  "timeout": 15
}
```

The word "usually" makes 15-30 seconds a typical range for prompt hooks, not a fixed rule.